**Limited and unrestricted networking in `anthropic_beta_environment`**

For an Anthropic Cloud environment, the `anthropic_beta_environment` data source of the Anthropic Terraform provider (public beta) reports its settings under `config.cloud`. That block has two read-only children. One is `packages`, the package manager configuration. The other is `networking`, the network configuration policy, which has two policy types named `limited` and `unrestricted`.

| Policy type | Path | Attributes listed |
|---|---|---|
| Limited | `config.cloud.networking.limited` | `allowed_hosts`, `allow_mcp_servers`, `allow_package_managers` |
| Unrestricted | `config.cloud.networking.unrestricted` | none |

The `unrestricted` nested schema lists no attributes, so all of the detail sits on the `limited` side, where three read-only attributes describe outbound access.

The first, `allowed_hosts`, is a List of String that specifies the domains the container can reach. The other two are Booleans, and each one permits a category of outbound access beyond the hosts in that list. They differ in the category that they cover. `allow_mcp_servers` concerns MCP server endpoints, specifically those configured on the agent. `allow_package_managers` concerns public package registries, such as PyPI and npm.

Reading `allowed_hosts` alone therefore gives an incomplete account of a limited policy. A registry or an agent's MCP server endpoint that is missing from the list can still be permitted through the matching Boolean, so the three attributes have to be read together.